One path, `/v1/organizations/rbac_groups`, serves both listing and creating an organization's role-based access control (RBAC) groups. A GET there produces a `*pagination.PageCursor[anthropic.RBACGroup]` page, and the Anthropic Go SDK exposes it as `client.Organization.RBACGroups.List`. A POST there creates a group and produces one `*anthropic.RBACGroup`. The SDK names that creation method `New`, so the call is `client.Organization.RBACGroups.New`.

```go
// client is the SDK client, ctx is a context.Context
var query anthropic.OrganizationRBACGroupListParams
page, err := client.Organization.RBACGroups.List(ctx, query)

var body anthropic.OrganizationRBACGroupNewParams
group, err := client.Organization.RBACGroups.New(ctx, body)
```